Explaining why financial results moved is a two-step process at Mercado Libre, as Anthropic's case study describes it. A first draft of the explanation is produced, and the business and finance teams validate it afterwards. The draft comes from Claude, which takes on that step because it is grounded in the business context of the company.